**Q: I want to use Claude more at work but can't tell which of my tasks it would help with. Could it figure that out from my schedule?**

Yes, provided you connect your calendar to Claude first. That link is set up through a connector, the feature for connecting your tools to Claude. Once the calendar is connected, you can ask Claude to look at it and identify tasks that it could support, for example: "Look at my calendar and pick out a few tasks you could help me with." Until then, you can do the exercise yourself by scanning your calendar for work that might benefit from having Claude as a thinking partner.